**Q: I thought Anthropic's own plugins were the locked ones and anything from my company was fair game to edit. Why can't I change the plugin our admin gave us?**

You have it reversed. Plugins in Claude can come from a few places: Anthropic's pre-built set, ones you add or build, and ones your organization provisions. The first two are yours to edit, and the pre-built plugins are in fact generic templates meant for customizing. You can't edit a plugin that your organization manages, which is why the one from your admin won't let you change it. The same restriction applies to a plugin that a teammate shared with you.

For a plugin you can edit, select it in your plugins and choose **Edit with Claude** from its menu.